**Why Claude answers mentions in a shared Slack channel but won't post there from elsewhere**

A Slack channel shared across workspaces in an Enterprise Grid may get replies when someone mentions Claude in it directly. That doesn't mean Claude can post into it on a request made in a different conversation. Writing in from outside is unavailable, and having all of the channel's workspaces in a single Claude organization doesn't change that. This is how Claude Tag treats Grid-shared channels, so aim such requests at a single-workspace channel or hold the conversation in one.